Fatima leads a machine learning team whose infrastructure runs on Google Cloud. A new hire's Claude Code setup, which uses Vertex, fails with "Could not load credentials", although Fatima's own works. She wants a short list of things to compare between the two machines.

Claude Code relies on the standard provider SDKs, so the error is handled as it would be for any GCP command-line tool. For Vertex, the list has three items. The new hire must have run this login command:

```bash
gcloud auth application-default login
```

Two environment variables must also be set: `ANTHROPIC_VERTEX_PROJECT_ID` and `CLOUD_ML_REGION`. Fatima asks the new hire to confirm the `gcloud` login, then to verify that both variables have values, and to fill in whichever of the three is missing before trying Claude Code on Vertex again.